Statements such as "no history found" or "N of M notes were usable" have to appear alongside the query that produced them, as does any record count. An empty document search is worded as "not found by search" and is not turned into "does not exist." The place where these results are collected, and from which the prose quotes, is called the figures block. Anthropic's Claude for Manufacturing breakdown-diagnosis skill makes it mandatory for any output containing a count, duration, ratio or absence.